**Re-scanning skills and naming a session from a hook**

An application built on the Claude Agent SDK for TypeScript can have skills scanned again, or give a session its title, from a hook that runs at session start. The title goes in `hookSpecificOutput.sessionTitle`. The re-scan is requested by returning this value:

```ts
reloadSkills: true
```

Both return values belong to the `SessionStart` hook event, and release 0.3.152 added support for them.